**Building the decision first, then sending it (Python)**

Approval and denial of a paused Claude Managed Agents (beta) tool call differ by very little in Python. Both name the waiting call's event ID, and the denial adds an explanation for the agent:

```python
approve = {"type": "user.tool_confirmation", "tool_use_id": "sevt_...", "result": "allow"}
reject = {
    "type": "user.tool_confirmation",
    "tool_use_id": "sevt_...",
    "result": "deny",
    "deny_message": "Do not create issues in the production project.",
}

client.beta.sessions.events.send("sesn_...", events=[reject])
```

Pass `approve` instead to let the tool run. Either dictionary is valid only for a call whose outcome is `ask`, and it travels through `client.beta.sessions.events.send`, with the session ID first.